Late in a migration, a systems administrator at a museum tries to create a new area for the collections team, connected to the museum's own storage. The call is refused, and he is about to change storage settings one at a time until something works.

Guessing is unnecessary. Create Workspace, the beta Claude API endpoint at `POST /v1/organizations/workspaces`, answered with HTTP 400 and `storage_verification_failed` in `error.details.error_code`. The code means the External Storage failed verification. The error includes `failed_checks`, which lists what to fix.

Because verification failed, the request changed nothing, so he has nothing to undo. He works through the items in `failed_checks` and then sends the request again. External Storage is chosen in the `inference_data_privacy` field, which needs `efs-2026-10-01` in the `anthropic-beta` header.